**When the MCP charter requirement came in, did groups have to pause their work or change how they ran things until the charter was finished?**

They did not. SEP-2149, created 2025-01-15, gave existing Model Context Protocol (MCP) Working Groups and Interest Groups a transition period of 8 weeks from the SEP's acceptance to create a charter, the document that sets out a group's mission, scope, leadership and work. During that period, existing groups continued to operate under their current processes.

The drafting was the responsibility of each group's Leads or Facilitators, and Core Maintainers reviewed and approved the charters. Continuing as before did not remove the deadline: a group without a charter after 8 weeks would be considered inactive and subject to retirement.